An operations lead has Claude connected to her team's project tracker. Claude can reach the tickets, yet she also wants it to follow the team's way of planning work, and she is unsure which piece is responsible for what.

Anthropic's "Complete Guide to Building Skills for Claude" divides the work between two layers. MCP is connectivity. It connects Claude to a service such as Notion, Asana or Linear, and it provides real-time data access and tool invocation. The guide sums it up as "What Claude can do." Skills, folders of instructions with a SKILL.md file, are knowledge. They teach Claude how to use the service effectively and capture workflows and best practices, summed up as "How Claude should do it." Access to the tickets comes from MCP, and her planning process belongs in a skill.